**Q: Do I really need a timeout on every command? If something Claude runs through the bash tool prompts for input, surely it gives up eventually.**

Don't count on it. With the Claude API's bash tool (`bash_20250124`), your application keeps one bash process alive, and a pipe to a live process never reports end-of-file. One way around that is a sentinel: a unique line printed after each command to mark where its output ends. A command waiting for input never completes, so its sentinel never prints, and the session stays blocked forever.

Give each command a deadline. Once it passes, stop the shell along with everything the command started, restart the session, and send the timeout message to Claude as a `tool_result` block with `is_error` set to `true`.